**Decision guide: does a request fit the Board Game Design plugin?**

The Claude marketplace lists a plugin called Board Game Design, which includes a skill named board-game-design. The skill's description says when it should be used, and the plugin's listing says what comes out. Four questions compare a request against both.

1. **Does the person want to create a game to play together?** The description of board-game-design opens with this condition: "Use when someone wants to make, create or design a game to play together". A request for a game idea is also named as a reason to use the skill.

2. **What kind of game is it?** Board games, card games and party games are the three kinds that the skill's description mentions.

3. **Who is it for?** The description lists family, friends, a couple and a club, and it also covers a game made as a present. A card game for a club fits this list, and so does a board game intended as a gift.

4. **Is the output what the person needs?** According to the plugin's listing, the result consists of rules, board and cards for a board or card game. The listing states that the game is tested in 2,000 simulated games and is ready to print. As subjects for the game, it names one's family, one's friends or an idea.

When the answers match, the plugin can be found at claude.com/marketplace/plugins/board-game-design.